In a role-playing game, non-player characters reply through Claude, and the client shows a canned line if nothing arrives quickly. The canned line fires mostly on turns that a backup model ends up answering.

Those turns go through server-side fallback, the beta Messages API feature that reruns a refused request on another model within one call. When the first model refuses before producing any output, the time to first byte includes that declined attempt. The player waits for the refusal and then for the fallback model to begin.

The client's wait threshold should allow for both attempts. To confirm the pattern, compare timings for responses with and without a `fallback_message` entry in `usage.iterations`. Sticky routing can shorten later turns: for about 1 hour, requests in that conversation can go straight to the fallback model and skip an attempt that's likely to be declined.